**Q: We rewrite our system prompt about once a month. Does that change what I should do with the eval from `/claude-api build-eval` when it finishes?**

It makes committing the eval the clear choice. An eval for a Claude app (test inputs, a runner that calls the app, and a grader for the outputs) is useful to the extent that you can run it again: after the next prompt rewrite, against the next model, or on next quarter's traffic. Monthly rewrites mean monthly reruns. The claude-api skill's `/claude-api build-eval` therefore ends by recommending that you commit the eval to your repository. It also offers "Don't commit", which fits only a one-off eval that nobody plans to run again.